The `extra_` parameters of the Anthropic Ruby SDK are `extra_query`, `extra_body` and `extra_headers`, passed under `request_options:` to add values to a Claude API request. When one of them carries the same name as a documented parameter, the extra value overrides the documented one. For security reasons, use them only with trusted input data.

```ruby
anthropic = Anthropic::Client.new
value = "example" # trusted input
anthropic.messages.create(
  max_tokens: 1024,
  messages: [{role: "user", content: "Hello, Claude"}],
  model: :"claude-opus-5-6",
  request_options: {extra_body: {my_body_parameter: value}}
)
```